**Why is the whole GPL text sitting inside Anthropic's skills repo? I thought it was just a collection of skill folders.**

The anthropics/skills GitHub repository includes a file named THIRD_PARTY_NOTICES.md, which gives attribution notices for third-party software that may be contained in portions of the product. One of the listed components is FFmpeg 7.0.2, Copyright (c) 2000-2024 the FFmpeg developers, and it is licensed under the GNU General Public License v3.0 (GPLv3). For that reason the notices file reproduces the full license text, headed "GNU GENERAL PUBLIC LICENSE Version 3, 29 June 2007". The same entry links to the FFmpeg source code at https://ffmpeg.org/releases/ffmpeg-7.0.2.tar.xz. FFmpeg 7.0.2 is the component named under the GPLv3 heading of that file.